Different signals from a prospect call for different follow-ups. A reply containing a product question earns an answer to it plus a 20-minute demo offer. Pricing-page visits from a good-fit lead who has ignored outreach suggest something gentler than a repeat demo request, such as a case study. An email open with no reply, from a lead nearing stale, warrants a final value-add item like an ROI one-pager, after which the lead is deprioritized. These three pairings come from the sample leads in the happy-path example for lead-triage, a skill in Anthropic's Small Business plugin.